The figures block of Anthropic's Claude for Manufacturing plugin, a code-produced table of every number a skill reports, has two placement rules in `computed-figures.md`. Where a skill already emits "the structured data behind the report," the block is part of that data. Where the output is a controlled document going to a customer or supplier, the block stays on the internal side.